**Writing a C# command-line tool with a `--profile` flag for Claude. Users may also have `ANTHROPIC_AUTH_TOKEN` set. Do I need to clear it first so the flag is honored?**

On the Anthropic C# SDK v13 (API version `2026-10-21`), you don't. Resolving a profile by name returns that profile's credentials when `ANTHROPIC_API_KEY` or `ANTHROPIC_AUTH_TOKEN` is set:

```csharp
AnthropicCredentials.Resolve(profile: "name")
```

The explicit profile takes priority over those two variables. This matches how v13 treats a credential passed to the client: it uses that one and ignores the environment. The `ANTHROPIC_PROFILE` environment variable is different. When no credential is passed in code, it's checked only after `ANTHROPIC_API_KEY` and `ANTHROPIC_AUTH_TOKEN`.